`runner.Params`, `runner.params()`, `$runner->getParams()` and `runner.params.update(...)` look alike but belong to four different SDKs for the Claude API. Each one reaches the request parameters held by the beta tool runner, the helper that loops over tool calls. The first is a public field in Go, the second is a Java method, the third is a PHP method, and the last changes parameters in place in Ruby.

```go
runner.Params.MaxTokens = 2048
```

```java
long current = runner.params().maxTokens();
```

```php
$current = $runner->getParams()['maxTokens'];
```

```ruby
runner.params.update(max_tokens: 2048)
```